The Events extension for the Model Context Protocol (MCP), defined in SEP-3415 (created 2026-10-05, status Final), adds events as a primitive separate from resources. Events describe domain-specific occurrences, such as a Slack message or a PagerDuty incident, that do not map to one specific resource. The existing `notifications/resources/updated` notification, which says that a resource URI changed, stays exactly as it was. A server MAY implement resource watching through events, but the resource notification and the event mechanism remain independent of each other.